``a `tool_result` that holds a `tool_reference` block`` is a 400 error from the Claude Messages API. A running result or late result triggers it by having a `tool_reference` block in `content`, even as the only block, because such a call accepts one result only. If the offending result is the call's first, replace it with one final result after the tool has finished. Include only the `tool_reference` blocks; other content beside them returns `cannot be mixed with other content`.